The tres-recon-gaps skill of the TRES Finance plugin for Claude Code sets rules for awkward reconciliation data. When `unitPrice = 0`, the fiat gap is shown as "—" while the token gap still displays. A negative `historicalBalance` is displayed as-is and flagged visually if it is extreme. If the user's asset filter leaves zero rows, the message is "No gaps found for [assets] on [date]".